# Building a workflow automation with the 4D Framework

"Tying it all together" is a lesson in AI Fluency for Small Businesses, a course on Claude Academy. Its 10-minute video applies all four dimensions of the 4D Framework (Delegation, Description, Discernment and Diligence) to a single goal: a repeatable workflow, augmented with AI, that automates common small business tasks.

**The starting point.** Work on the automation begins with Problem Awareness, which means analyzing the workload the business actually has. The owner looks at what customers are asking and which patterns keep repeating.

**Delegation.** Task Delegation is the decision about which work goes to AI. The question to ask is "should AI do this?", because "can it?" is not enough on its own. Frequently asked questions with documented answers are great candidates. Complaints and judgment calls stay with people.

**Description.** An AI-powered workflow is guided by three descriptions: Product, Process and Performance. A rich Description states what the system produces, lays out its step-by-step logic, and sets its tone, boundaries and behavior rules.

**Discernment.** The owner practices this dimension by testing the automation iteratively with real examples. Real-world testing exposes gaps that the written descriptions miss.

**Diligence.** Automating a business process calls for a plan that covers three kinds of Diligence: Creation Diligence, Deployment Diligence and Transparency Diligence.